**Q: Built express admin setup. No Connect button in Claude. Why?**

Look at your authorization server metadata. For Enterprise Managed Auth on Claude Team and Enterprise plans, check two things when **Connect** is missing from the auto-connect setup:

1. The metadata lists the `ema_issuer:manage` scope in `scopes_supported`. Claude shows the **Connect** button based on that entry.
2. If you use Claude's Client ID Metadata Document, the metadata lists `none` in `token_endpoint_auth_methods_supported`.

The second check applies only to servers that use that document. If you'd prefer not to advertise the scope, email `mcp-review@anthropic.com` to have your listing marked instead. Express admin setup is optional, so you can also register the issuer URL by hand in your test workspace.